**Self-hosted sandbox or cloud sandbox**

Self-hosted sandboxes replace Anthropic-managed cloud sandboxes as the place where a Claude Managed Agents (beta) agent executes its tools. Pick them when tool execution, files and network egress should remain in infrastructure you control. The change has limits: Anthropic keeps running the agent, and it still receives the inputs and outputs of tool calls. A separate offering, self-hosted Claude Managed Agents, covers the case where you want the whole service, not only the sandboxes, on your own infrastructure.